Picture a chat interface that has shown half of a streamed Claude API answer when the API runs into a problem. Changing the response code is no longer possible, because HTTP 200 was returned at the start of the stream. The SDK also won't send the request again on its own. What the client gets is a message within the stream that describes the failure, and the Claude API calls that message an error event.